A freelance consultant named Devraj has taken on a client who runs an outdoor gear business on BigCommerce. The client's list of worries is long: shoppers quit partway through paying, discount codes may be eating the margin, and hardly anyone joins the mailing list. Devraj would like one tool that reaches all three.

He finds BigCommerce Sales & CRO - Automations.app in the Claude marketplace. The listing says that the plugin contains ten skills, which cover conversion rate optimization (CRO), product pages, checkout drop-off, Multi-Storefront, coupon profitability, gamified and exit-intent popups, embedded signup forms, and email marketing.

Devraj matches the client's worries to those topics. Unfinished payments fall under checkout drop-off, the discount codes under coupon profitability, and the thin mailing list under embedded signup forms, popups, and email marketing.